**Before a first call to the Claude API**

Getting ready to send Claude a request from code takes three things. The developer needs an account, a key and some credit. The account is a Claude Console account, and the API key comes from platform.claude.com. Credit should be confirmed ahead of the first call and added when there is none; both steps happen in the Claude Console, on its Billing page.